One leftover certificate shows up when a garden-center chain audits Claude's link to its stock server. Someone suggests it "must be from an old setup we forgot to note" and wants to wave it through.

A Claude Enterprise MCP tunnel check sets strict terms for that explanation. A certificate authority (CA), old or new, accounts for one certificate under **Certificates** this way only if all three hold:

- An extra-CA case applies: a failed or unfinished replacement or a lost CA whose old certificate a proxy might still serve, an install that once connected printing nothing or an unlisted fingerprint, or a return to the old CA.
- A running proxy might still serve that CA.
- You have no record of its fingerprint.

With no such history and no running proxy that might serve it, the chain's explanation doesn't qualify.